**What "qualified" ZDR means for structured outputs**

"Qualified" is the zero data retention (ZDR) eligibility level of structured outputs, the Claude feature for responses that conform to a JSON schema. Your prompts are not stored, and neither are Claude's outputs. The JSON schema is the only thing cached, and it stays for up to 24 hours since its last use. Restrictions apply to Covered Models.